Right after Anthropic rotates its signing keys, a service may receive a legitimate Claude Code session token signed with a key absent from its cache. The correct response is to download the JSON Web Key Set one more time and reject the token only if the key is still unknown. Pinning one key is the wrong approach, since rotation happens periodically and pre-rotation keys stay published long enough for existing tokens to verify. The header field to match is `kid`. This applies to `CLAUDE_CODE_SESSION_ACCESS_TOKEN` in self-hosted environments (public beta, Team and Enterprise plans).